**I set up my calendar connector on claude.ai. I figured it only works in the browser and is always active in every chat there. Right?**

Neither assumption holds. A connected connector is available in your Claude conversations on the web, desktop and mobile. You also choose in each conversation whether Claude can use it.

In a new or existing chat, select **+** in the message box and find the connector under **Connectors** or **Plugins**. The toggle next to it controls whether Claude can use the connector in that conversation, so turn it on if it's off. Be aware that outside a project, turning the toggle off also turns the connector off in your new chats until you switch it back on.